# Questions and Answers on MCP App Widget Resources

The answers below come from the `build-mcp-app` skill in Anthropic's `mcp-server-dev` plugin. A widget is an interactive component that an MCP server serves as a resource and a host renders inline in chat.

**Which needs require a widget?** Elicitation, the spec-native input mechanism, lacks scroll and search, so a large or searchable list needs a widget. The same holds for a visual preview before choosing, for chart, map or diff views, and for progress that updates live.

**How is the resource registered in TypeScript?** `McpServer` comes from `@modelcontextprotocol/sdk/server/mcp.js`, while `registerAppTool`, `registerAppResource` and `RESOURCE_MIME_TYPE` come from `@modelcontextprotocol/ext-apps/server`. `registerAppTool` takes the server, a tool name, an object with `description`, `annotations`, `inputSchema` and `_meta: { ui: { resourceUri } }`, and a handler that returns data. The matching resource looks like this, with `pickerHtml` as the HTML string:

```typescript
registerAppResource(
  server,
  "Contact Picker",
  "ui://widgets/contact-picker.html",
  {},
  async () => ({
    contents: [{
      uri: "ui://widgets/contact-picker.html",
      mimeType: RESOURCE_MIME_TYPE,
      text: pickerHtml,
    }],
  }),
);
```

**What makes the host render the HTML interactively?** The MIME type does. It must be `RESOURCE_MIME_TYPE`, whose value is `"text/html;profile=mcp-app"`; this tells the host to build an interactive iframe and not merely display the source. The `ui://` scheme is only a convention.

**Can a widget reach external origins?** The default is block-all. Origins are declared on the resource through `_meta.ui.csp`, the content security policy, using `connectDomains`, `resourceDomains` and `baseUriDomains`. Claude currently restricts `frameDomains`.

**What affects layout in Claude?** Setting `prefersBorder: false` in the resource's `_meta.ui` removes the host's outer card border on mobile. The pixel values in `hostContext.safeAreaInsets: {top, right, bottom, left}` should be respected to account for notches and the composer overlay.